# Welcome note: your first week with our agent repository

Hello Tomás,

Our Claude Platform agents live in the repository as files. We use `ant apply`, a command that version 1.30.0 of the `ant` CLI added on September 3, 2026. It creates and updates agents, environments, skills, memory stores, and deployments from those files. To change an agent, edit the file that describes it and run:

```
ant apply
```

The command prints a plan. Read it, then approve it.

You will see `claude-lock.json` among the changed files. That is the lockfile `ant apply` writes, and it belongs in your commit. With it in the repository, later runs on your machine or in CI update the same resources instead of creating new ones.

For credentials, create a personal key in the Claude Console. This key type has existed since August 27, 2026. It acts as you, with your permissions, and it stops working if you leave the organization. For that reason our scheduled jobs use a service account key, introduced on the same date. It acts as a service account with that account's permissions and stops working when the service account is archived.

The Console lets you scope either kind of key to a single workspace or to the organization. Choose the single workspace for now, since all your work this week is there. An organization-scoped key works on admin endpoints, and also in any workspace where its account is a member and can use the API.

See you Monday,
Ines